At a catering company, a Go program asks Claude for a season's worth of menus and shopping lists in one reply. Short requests succeed every time. The long ones sometimes end in a failure or a timeout with nothing returned, mostly from the kitchen's office network.

The pattern fits a non-streaming Messages request with a large `MaxTokens`, the setting that allows a long reply. Some networks might drop a connection after it has been idle for a certain period. If that happens, the request can fail or time out without receiving any response from Anthropic.

With the Anthropic Go SDK, avoid pairing a large `MaxTokens` with `client.Messages.New()`. For longer-running requests, consider the streaming Messages API through `client.Messages.NewStreaming()`. Setting `option.WithRequestTimeout()` doesn't remove the risk, since an idle connection can still drop. Once started, a stream fails by default after 5 minutes with no data.